An operations director wonders whether a coding agent is only for programmers, or whether sales, support and data staff could also use it on their repetitive chores.

Garner Health, a healthcare technology company, chose the wide rollout. Anthropic's article "Running auto mode in production", dated August 7, 2026, reports that Garner rolled out Claude Code in February to all 550 employees across every function. The tool is wired into all the core systems, including Salesforce, Zendesk and Snowflake. Employees are encouraged to spend about two hours a week automating the most repeatable parts of their job.

The director can take three concrete elements from this case: access for everyone, connections to the core systems, and a suggested weekly amount of time. The article adds that this scale came with permission-management overhead before Claude Code's auto mode, in which a classifier evaluates each action.